**Auto-approving plans and reading them afterward in Claude Code**

*Two things: skip the "approve this plan" prompt, and archive the plan once it goes through. How?*

Both work through hooks on Claude Code's `ExitPlanMode` tool, which asks for plan approval before Claude leaves plan mode.

To skip the prompt, use a `PreToolUse` hook that returns `permissionDecision: "allow"` inside `hookSpecificOutput` and sets `updatedInput` to the tool input it received. `"allow"` alone is not enough for this tool; it needs `updatedInput` beside it.

To archive the plan, use a `PostToolUse` hook, which fires after the tool runs. The plan text is in `tool_response.plan` and the file location is in `tool_response.filePath`. Watch the naming: the tool input calls the path `planFilePath`, while the response calls it `filePath`.